**Q: A page in my flow loads slowly. I assume the browser `wait` tool in Claude's beta Messages API can sit there for a full minute in one call?**

It can't in a single call. The input for the browser toolset's `wait` tool, `BetaBrowserWaitInput`, has a required `duration` measured in seconds, and that number must fall between 0 and 30. A value of 60 is above the maximum. The tool pauses for the duration it is given. Besides `duration`, the input accepts an optional `tab_id`, which names the tab to act on and falls back to the active tab when omitted. The longest single pause looks like this:

```json
{ "duration": 30 }
```